**When the Claude organization API cannot confirm a group's owner access**

If the Claude organization API is unable to complete its check on whether an RBAC Group in a request grants owner access, it leaves everything unchanged. Sending the identical request again does not resolve this; the way forward is the organization's admin settings in Claude. The failure is reported with HTTP status 400, a details object named `RBACGroupOwnerAccessUnconfirmedErrorDetails`, and the following error code:

```
error_code: "rbac_group_owner_access_unconfirmed"
```